**Q: My understanding is that MCP in Claude Code is pull-only: I ask something, Claude calls a tool. So there's no way for it to respond to a Discord message while I'm at lunch, right?**

That understanding misses one capability. An MCP (Model Context Protocol) server can also act as a channel, meaning it pushes messages into your Claude Code session rather than only giving Claude access to a tool. With a server working as a channel, Claude reacts to external events while you're away. Discord chats are one such event source, and Telegram messages and webhook events are others. As with any MCP server, confirm that you trust it before connecting, because servers that fetch external content can expose you to prompt injection risk.